**Does the Claude Agent SDK give me back one response object?**

I'm used to calling a function and getting a single reply. In the TypeScript Claude Agent SDK, do I just await a call and read the answer?

**Answer:** No. The basic entry point is `query()`, and it hands you an async iterable of messages instead of one finished reply. You give it a `prompt` and an `options` object, then step through the messages with `for await`:

```typescript
import { query } from '@anthropic-ai/claude-agent-sdk';

const q = query({
  prompt: 'List the files in this folder',
  options: { /* configuration */ }
});

for await (const message of q) {
  // Process messages
}
```

Your own handling code goes inside the loop. The `options` object holds settings such as `maxTurns`, `cwd`, `model`, `executable` and `allowedTools`.